"What if the AI's first guess is wrong and I know better?" asks a senior release manager who is weighing an automated first responder for broken builds. Sachin Malhotra addressed this in his August 18, 2026 article about Claude Tag, which puts Claude in Anthropic's on-call Slack channel for CI/CD failures. He wrote that even with its tools and context, the on-call Claude doesn't always get it right the first time, and that human intuition and experience matter. Claude Tag lets the team troubleshoot in what he called "multi-player mode": either the human or Claude can steer the investigation or add a hypothesis in real time, together. In such a setup, the release manager would add her own theory to the investigation as it unfolds.